**How to begin a Linked billing integration on the Claude API**

Linked billing is a beta feature of Claude Platform OAuth that lets your app bill Claude API requests to a customer's own Claude organization. Only requests that send `billing_policy` need the beta header, `user-profiles-billing-2026-10-01`. Endpoints, parameters and behavior can change during the beta.

1. **Add the button to your product.** Anthropic specifies a "Link your Claude organization" button for OAuth apps that use Linked billing. The specification covers the button's HTML, CSS, colors and logo, so your front-end team has a defined design to work from. It lives at https://platform.claude.com/docs/en/manage-claude/oauth-apps/buttons#linked-billing.

2. **Link a test customer first.** The guide "Link and bill a customer" walks through linking a customer and billing requests to them, and its starting point is a test customer. Find it at https://platform.claude.com/docs/en/manage-claude/oauth-apps/linked-billing/link-and-bill-a-customer.

3. **Tell customers who can approve.** Approval takes place on Anthropic's page at `auth.claude.com`, outside your product. The approver must hold the Admin or Billing role in the organization being linked. The page uses the Claude account that is signed in to the browser and lists only that account's organizations.

4. **Prepare them for the spend cap screen.** A spend cap limits what your app can bill a customer each month. On the screen titled **Set a monthly spend limit**, the approver either types a cap in whole US dollars or picks **Continue without a limit** and confirms.

5. **Confirm the link in your own interface.** Anthropic emails the customer when your back end exchanges the code after approval, but it doesn't guarantee that an email is sent or delivered. Your product should show the customer that they are linked.